**Internal help desk reply: "Can I invite teammates through the Admin API on Claude Platform on AWS?"**

Hi Priya,

No, the invite endpoints aren't offered there. The Claude Admin API covers members, invites, workspaces and API keys for a Claude Console organization, but Claude Platform on AWS exposes only a fixed subset of it.

You also asked which key to use. On this platform you send requests to the platform's base URL and authenticate with the platform's credentials, in place of the standard Admin API credentials such as a Console Admin API key. Claude Models on Google Cloud (Anthropic managed) works the same way, with its organization-level base URL.

This is the complete set that you can call on AWS:

- **Workspaces.** Create, get, list, update and archive on `/v1/organizations/workspaces`.
- **External keys.** These serve customer-managed encryption keys (CMEK). You can register, get, list, update and delete them on `/v1/organizations/external_keys`. A key is validated when you attach it to a workspace.
- **Telemetry destinations.** The telemetry destination endpoints are available.
- **Compliance settings.** Get and update on `/v1/organizations/compliance_settings` read and change the setting for the Compliance API, the API that retrieves an organization's audit and activity data.
- **Usage and cost.** `/v1/organizations/analytics/usage` and `/v1/organizations/analytics/cost` belong to the Usage and Cost Analytics API and are in beta.

For the spending chart you mentioned, build on those two analytics endpoints. The Usage and Cost API that your old notebook calls is the legacy API for the same data, and its endpoints aren't in the AWS set.

Your workspace provisioning script can go ahead once you change its base URL and credentials.